# Code review: moving a shared Claude Code GitHub Action job to federation

**Context.** An organization installed the Claude GitHub App once at the organization level and defined its Claude Code GitHub Action job as a reusable workflow, meaning a job written once that each repository calls. This pull request replaces the stored secret with workload identity federation. It adds these inputs to the action's step and changes nothing else:

```yaml
anthropic_federation_rule_id: fdrl_...
anthropic_service_account_id: svac_...
anthropic_workspace_id: wrkspc_...
```

**Blocking: the permission is missing.** Federation works by exchanging the workflow's GitHub OpenID Connect (OIDC) token for Claude API access through a Claude Console service account. The workflow must be granted this permission:

```yaml
permissions:
  id-token: write
```

The description says it was omitted because the job passes its own `github_token`. The action needs `id-token: write` for the federation exchange in that case too.

**Blocking: an input is missing.** Add `anthropic_organization_id`, set to our Anthropic organization ID. Of the four federation inputs, only the service account ID and the workspace ID are optional.

**Optional cleanup.** `anthropic_service_account_id` can be dropped, since the federation rule created in the Console already targets a service account. `anthropic_workspace_id` can be dropped only if the rule targets a single workspace, so please confirm how ours is configured.

**On the structure.** Keeping the reusable workflow is sound. Quick setup and manual setup each configure one repository at a time, so an organization rollout either adds the workflow file to every repository or has every repository call one shared job. The other route for credentials is an organization-level Actions secret, which saves each repository from holding a copy but is still a long-lived secret.